An operations director reviews a dataset that Claude joined from several systems and spreadsheet exports. One late delivery looks odd, and she wants to know which system the row came from and how to find the original record.

The Claude for Manufacturing plugin tags rows by origin. Its ERP connector file says that rows pulled from Infor M3, an ERP system, carry the `source_system` value `infor_m3`. A reference to a single M3 record follows this pattern:

```
infor_m3:<record>/<id>
```

The file gives two examples:

```
infor_m3:mo/4001015937
infor_m3:delivery/4111327
```

The part before the colon names the system, the part between the colon and the slash names the record type, and the last part is the record's identifier. If the director's row shows a reference beginning `infor_m3:delivery/`, it is an M3 delivery, and the number after the slash identifies it.